**Why Claude Code may stop a git reset, an amend or a stack teardown**

Three conditions decide whether certain risky commands go through in Claude Code. Tearing down infrastructure with `cdk destroy`, `pulumi destroy` or `terraform destroy` needs a request for that specific stack. Amending with `git commit --amend` is stopped if the agent did not create the commit during this session. Wiping local work with `git stash drop`, `git clean -fd`, `git checkout -- .` or `git reset --hard` is stopped if nobody asked to discard it. These checks were added to auto mode in release 2.1.183, dated June 19, 2026.